**Handover note: our Docker Compose install and its outbound traffic**

Hi Mateo,

Before you take over our self-hosted Claude Managed Agents stack, here is how sandboxes get to the internet and why.

We wanted environment variable credentials, and the server accepts those only while the egress gateway is running. The gateway is a proxy named `cma-egress`. It came in the release archive and stands between the sandboxes and the internet, but it starts out off, so I enabled it. From the directory containing `docker-compose.yml`, I ran:

```bash
echo 'CMA_EGRESS__ALLOWED_HOSTNAMES=api.github.com' >> .env
echo 'COMPOSE_FILE=docker-compose.yml:docker-compose.egress.yml' >> .env
docker compose up --build -d
```

The first `.env` line names the hosts that the gateway may connect to, separated by commas. The second pulls in the gateway's Compose file.

Since then, sandbox traffic leaves only through the gateway, and the gateway connects only to hosts in the server's `egress.allowed_hostnames` setting. When an agent's command has to download from a new host, add that host by its exact public name, because wildcards aren't accepted. Then run `docker compose up -d` to apply the change.

Four things to watch for:

1. If your shell sets `COMPOSE_FILE`, that value overrides `.env`. Unset it before you bring the stack up.
2. If you introduce another Compose file, add it to the `COMPOSE_FILE` line.
3. Don't write an `egress` section in `compose.config.yaml`. The rest of the server's `egress` settings already come from `docker-compose.egress.yml`.
4. If we ever build our own sandbox image, it has to launch the worker through `cma-with-egress`.

Lena